**Can a one-CPU Arm machine host self-hosted Claude Managed Agents?**

A single-CPU Arm machine can host the Docker Compose stack of self-hosted Claude Managed Agents with one adjustment. The architecture is fine, since Arm and x86-64 both qualify. The CPU count falls below the expected two, so `.env` needs a line that states how many CPUs the host has, through `CMA_SANDBOX_CPUS`:

```bash
CMA_SANDBOX_CPUS=1
```

Install the latest Docker Engine with its Compose plugin (invoked as `docker compose`, not as the older `docker-compose`), plus `openssl` and the `ant` CLI, on that same machine.